**`BetaModelLine`**

`BetaModelLine` is a string type in the Claude platform's beta Models API that identifies a Claude model line, such as `opus` or `sonnet`. The reference defines five values for it:

```
"haiku"
"sonnet"
"opus"
"fable"
"mythos"
```

The set is open to growth: according to the API reference, more lines may be added as new values. A value outside these five could therefore appear later.